# Troubleshooting: Claude Code isn't using the advisor I chose

The advisor is Claude Code's deprecated tool for consulting a second, typically stronger model during a task. Claude decides when to call it, so it isn't necessarily consulted on a given turn. If it seems never to apply, check these causes.

**The platform doesn't offer it.** Amazon Bedrock, Google Cloud's Agent Platform, and Microsoft Foundry don't have the advisor. It works only with the Anthropic API, Claude Platform on AWS, or Claude Models on Google Cloud (Anthropic managed). On either of those last two, confirm that Claude Code is v2.1.300 or later.

**An allowlist excludes the saved model.** When your settings contain an `availableModels` allowlist and the saved advisor falls outside it, Claude Code doesn't invoke that advisor. Run `/advisor` and choose a model that the list allows.

**The main model doesn't support that advisor.** Use `/model` to move to a compatible main model. When the switch happens partway through a conversation, follow it with `/compact` or `/clear` to make sure the advisor applies.

**Fable is waiting for consent.** On some plans, selecting Fable as the advisor also requires you to consent to billing Fable usage to usage credits.

**The turn-off date has passed.** The advisor turns off on January 5 or January 20, 2027 UTC, depending on the account and platform. Using it afterward requires `CLAUDE_CODE_ENABLE_DEPRECATED_ADVISOR` set to `1`, Claude Code v2.1.353 or later, and a restart.